# The worker and its credentials

A self-hosted sandbox in Claude Managed Agents (beta) divides the work in two. Claude runs on Anthropic's side and determines which tool to call next. The *worker*, a program on your infrastructure, carries out the bash and file tool calls, returns each result, and can also serve custom tools.

Moving from a cloud environment to this arrangement introduces three things that did not exist before. The first is a `self_hosted` environment. The second is an *environment key*, the credential that the worker authenticates with, which you generate in the Claude Console. The third is the worker itself, which you run.

The key is separate from the credentials that your application uses, and looking after it is one of your duties as operator of the worker hosts. You store it and you rotate it. The same role covers hardening the sandbox image, controlling what network traffic can leave, and isolating each session from the others. In a cloud environment you operate none of this.

Worker authentication takes a different form on two cloud platforms. On Claude Platform on AWS and on Claude Models on Google Cloud (Anthropic managed), the platform's own credentials take the place of the environment key, so a migration there adds the environment and the worker but no key.

The origin of the worker program also varies. Claude Models on Google Cloud (Anthropic managed) requires you to write your own worker instead of running a prebuilt one. A team on that platform therefore builds the worker, has it authenticate with the platform's credentials, and operates the hosts it runs on.